# The ELA mapping in `differentiation.json`

`k12-lesson-differentiation` is one of four agent skills in Anthropic's GitHub repository anthropics/k12-teacher-skills, which holds the skills included with Claude for Teachers. The skill adapts an existing lesson into below, at and above proficiency-level versions while keeping core content consistent across tiers. When the subject is English language arts (ELA), the skill loads `references/ela.md`, and that file ends with an ELA mapping: a list of what goes into a file named `differentiation.json`.

Every path through the skill writes this mapping into `differentiation.json`, in step 5a. Beyond that, the mapping's role is limited. It decides what the content is and which page carries it, and it never decides layout.

Several entries in the mapping sit under `shared`. Three of them establish what the lesson is about:

- `shared.subject` takes the value `"ELA"`.
- `shared.standard_code` and `shared.standard_text` hold the CCSS-ELA standard, copied verbatim rather than paraphrased.
- `shared.anchor_task` holds two things together: the shared text and the essential question.

These fields line up with the skill's rules for ELA lessons. Rule R2 states that every tier addresses the original standard, and the teacher plan template prints the target standard verbatim in its header. The plan's overview paragraph also confirms that the text is shared across all tiers, and `shared.anchor_task` is where that text is recorded alongside the essential question.